Hana meant to give a support channel only Jira. Afterward Claude could also reach Salesforce and Gong there, and she doesn't remember turning those on. She recalls choosing an entry called "Account team" from a dropdown on the Jira connector's page.

That entry was a bundle, a named group of access in Claude Tag. Under **Assign access** on a connector's page, each row has an **Access** picker with two kinds of entries. The connector's own credentials come first. After them comes each bundle on the **Bundles** tab that holds one of the connector's credentials. Selecting a bundle attaches that whole bundle at the place, along with everything else it holds, which is how the other two services arrived.

When she wants only Jira in a channel, Hana picks one of the connector's own credentials from the top of the list.